Opaque state handles are a non-normative recommendation of SEP-2567 (created 2026-03-11) for Model Context Protocol (MCP) servers. A state handle is the identifier a creation tool returns so that later calls can refer to server-held state. An opaque one, such as `bsk_a1b2c3`, carries no readable internal structure. The contrast is a handle like `cart_user42_2026-03-11`, whose visible parts invite clients to parse it or models to guess it.

```jsonc
// ← result of create_basket
{ "content": [{ "type": "text", "text": "Created basket bsk_a1b2c3" }],
  "structuredContent": { "basket_id": "bsk_a1b2c3" } }
```